A backend engineer named Tomasz has been asked to build a polling tool that people open during Zoom meetings. He is unsure which code belongs on his server and which runs on the participant's screen.

The zoom-apps-sdk skill in the Zoom plugin from anthropics/knowledge-work-plugins describes a Zoom App as having three parts. The frontend is a web page that runs in Zoom's embedded browser, the browser built into the Zoom client. The backend handles OAuth, meaning authorization, and API calls. The Zoom Apps SDK (`@zoom/appssdk`) is the bridge between them.

For Tomasz, that puts the poll interface in the frontend and the authorization and API work on his server. The skill marks `concepts/architecture.md` as its foundation document and says that without this understanding, "nothing else makes sense."